# Memo to the IT lead: adopting the Claude Tag API

**Recommendation.** Manage Claude's Slack behavior through the Claude Tag API, and begin with one workspace.

**What it gives us.** Claude Tag settings determine whether Claude is on in Slack and how it acts, for example which instructions and model it uses. The API lets us tailor them per team without opening each channel in claude.ai. It suits four needs: turning Claude on or off in a single channel, keeping behavior uniform across a workspace's channels, approving channels before Claude answers in them, and storing Slack configuration in a repository. Where a channel should follow its inherited value, we send nothing.

**The alternative.** Organizations that already use Terraform should manage Claude Tag with Terraform instead. We don't use it, so the direct API is the fit.

**Eligibility and access.** We qualify because we are a Claude Enterprise organization, the only kind that can use this API. It is a beta, with the header `experimental-claude-tag-2026-10-21`. Our Python scripts need an Enterprise Admin API key in `ANTHROPIC_API_KEY`.

**First change.** The events team asked that Claude stay quiet when a Slack guest is in a channel. The guest policy governs that case, and `restrict` stops Claude from answering:

```python
import anthropic

client = anthropic.Anthropic()

workspace = client.beta.organization.claude_tag.slack_workspaces.update(
    "slws_011CZkZnWa7xPc3uJfZe5LgT",
    settings={"guest_policy": {"type": "restrict"}},
)
```

**Risk.** This update can end Claude's running sessions in channels that inherit the workspace's guest policy. Applying it to an individual channel carries the same risk for that channel. I propose announcing the change and running it after working hours.